**Q: Both endpoints start with `/v1/messages`. Does the permission to send a prompt also cover the token count endpoint?**

The shared prefix is misleading: they are two separate IAM permissions. On Claude Models on Google Cloud (Anthropic managed), the mapping is:

- `POST /v1/messages` (send a message) needs `messages.create`.
- `POST /v1/messages/count_tokens` (count tokens) needs `messages.countTokens`.

Each route checks for its own permission, and Google Cloud returns an HTTP 403 error to a caller that doesn't hold it. With the predefined roles, the two come together. `roles/claude.user` and `roles/claude.admin` each contain both, while `roles/claude.viewer` contains neither. An app that counts tokens before it sends a prompt is covered by `roles/claude.user`.